# Code Review: The PDF Section of a `SKILL.md`

A contributor submitted this passage for an Agent Skill, whose instructions live in `SKILL.md`:

```markdown
## Extract PDF text

PDF (Portable Document Format) files are a common file format that contains
text, images, and other content. To extract text from a PDF, you'll need to
use a library. pdfplumber is recommended because it handles most cases well.
```

**Review comment: too verbose.** When a skill activates, the whole body of `SKILL.md` is loaded into the agent's context window, next to the conversation history, the system context and any other active skills. Each token here competes with all of that for the agent's attention, and the opening sentence tells the agent something it already knows.

Apply this question to each piece of content: "Would the agent get this wrong without this instruction?" For the definition of a PDF the answer is no, so it goes. Where you can't tell, test it. Keep the things the agent lacks on its own, namely project-specific conventions, domain-specific procedures, non-obvious edge cases and the particular tools or APIs to use.

**Suggested replacement:**

````markdown
## Extract PDF text

Use pdfplumber for text extraction. For scanned documents, fall back to
pdf2image with pytesseract.

```python
import pdfplumber

with pdfplumber.open("file.pdf") as pdf:
    text = pdf.pages[0].extract_text()
```
````

This version names the library, gives the fallback for scanned documents and shows a short Python example. One broader check applies before merging: if the agent already does the entire task well without this skill, the skill may not be adding value.